Output tokens can rise once Claude Fable 5.1, or another model with preserved thinking, reads recent turns without their earlier reasoning. That is the cost of both fixes for turns retained after a cut, a summary from your code, or a pause following compaction at a token threshold, where the thinking no longer matches its conversation and fails the prefix check. One fix edits the history: take out the `thinking` and `redacted_thinking` blocks and preserve everything else. The other sets the Claude API's beta option `prefix_mismatch_behavior` to `"drop_block"`, which must accompany each request that includes those turns.